**I plan to key per-person counters in our Inference hooks server on the email address. It's always present, right?**

It isn't. The `actor` object in the prompt frame describes the principal the request is attributed to, and its `id`, `email_address`, and `groups` can each be null.

```json
{
  "type": "user",
  "id": "user_01AbCdEfGhIjKlMnOpQrStUv",
  "email_address": "alice@example.com",
  "groups": [{ "name": "Finance" }]
}
```

For counters, `id` fits well: it is a tagged identifier of the form `user_01AbCd...` that stays stable across requests for the same account. Your AI security server still needs a path for a null `id`. The object is discriminated on `type`, whose value is `"user"`, so check that first. Inference hooks are for Claude Enterprise organizations only.